**The usual Claude plugin: connector plus skills**

A Claude plugin for a product most often contains two pieces. The MCP connector lets Claude reach the product, and the skills get Claude to use it the way the developer intends. Both are packaged together, so one listing gives people all of it. There is an exception: a connector with a few well-named tools that Claude can use without guidance may not need skills at all.